Mei's language-practice app keeps most of the people who try it, yet when a board member asks where next month's users will come from and what each will cost, she has no answer. Anthropic's Founder's Playbook, a guide for AI-native startups, treats this gap as an unmet exit criterion for the Launch stage, the phase that follows the minimum viable product.

The criterion is that growth is repeatable and channel-driven. In the guide's account, retention alone does not satisfy it. A founder must also be acquiring users predictably through specific channels, with understood unit economics. It names three figures: CAC (customer acquisition cost), LTV (lifetime value) and payback period, which should be "numbers you know and can defend." For Mei, meeting the bar means naming the channels that bring users in predictably and being able to state and defend all three numbers when the board member asks.